# Interface agreement between a gateway and its Claude API clients

**Scope.** This agreement covers services that reach the Claude API through a gateway, where the gateway checks a token of its own and the API behind it checks an API key. The services use the Anthropic C# SDK v13, Go SDK v2 or Java SDK v3.

**Background.** C# v12, Go v1 and Java v2 sent a key and a token together, each in its own header, whenever a client had both. The SDK releases for API version `2026-10-21` put an API key and an authentication token in the same header, so a client holds only one credential, and the second value has to be added as a header.

**What clients send.** The gateway token travels in `Authorization` and the API key in `X-Api-Key`.

- C# services keep `AuthToken` as the credential and set `X-Api-Key` with `ExtraHeaders`.
- Go services keep `option.WithAuthToken` and add the key with `option.WithHeader`:

```go
client := anthropic.NewClient(
	option.WithAuthToken(gatewayToken),
	option.WithHeader("X-Api-Key", apiKey),
)
```

- Java services set both headers themselves:

```java
AnthropicClient client = AnthropicOkHttpClient.builder()
    .putHeader("Authorization", "Bearer " + gatewayToken)
    .putHeader("X-Api-Key", apiKey)
    .build();
```

**What the gateway does.** It removes its `Authorization` header from the request before passing the request on. The step is required for all three languages, since the Claude API expects one credential for each request, and here that credential is the API key.